A platform engineer at a game studio, Tomás, is told that Claude Code began behaving differently for one group of developers on Tuesday. He suspects that an edit to their configuration profile is responsible, and he wants to line the edit up with a version number.

He can query `GET /v1/compliance/activities` in the Claude API for activities of type `org_claude_code_managed_settings_profile_updated`, which record updates to Claude Code managed-settings profiles. Three fields give him the trail. `profile_id` is the tagged ID of the updated profile, beginning with `cmsp_`. `previous_version` is the profile's version number immediately before the change, and `current_version` is the number immediately after it. An optional `attestations` array may be present too. By matching `profile_id` and chaining each `current_version` to the next `previous_version`, Tomás can order the edits, though the settings document itself is not included.